A backend engineer at a small online bookshop runs a vector search database behind the site's "similar titles" feature. She already works with Claude and wonders whether the database's own makers have packaged any skills that an agent could use for that product.

Her database is Qdrant, and the answer is a plugin named Qdrant Skills. Qdrant itself is the maker of the plugin, which is the point she cared about. The plugin provides agent skills for Qdrant vector search, so its subject is the system that she runs.

To find it, she goes to the Claude plugin marketplace, where Qdrant Skills has its own listing at claude.com/marketplace/plugins/qdrant-skills. The listing shows "Made by Qdrant" and describes the plugin's contents as "Agent skills for Qdrant vector search".